**`!restart` at a channel's top level (Claude Tag)**

`!restart`, sent at a channel's top level, replaces the channel's session, which is the one Claude works from outside any thread.

```text
@Claude !restart
```

The fresh session picks up from where the old one left off. Only some Claude Tag channels have a session of their own. In a channel without one, Claude restarts nothing and tells you so in a note only you can see.